# Where Claude for M365 keeps conversation content

Claude for M365, Anthropic's add-in for Microsoft Office apps, saves conversations on the user's own device in IndexedDB databases, a form of browser storage inside the webview that Office provides. The main database is `claude-chat-history`, which is scoped to one user, one organization, and one Office app.

Its core contents are transcripts with their titles and timestamps. A transcript includes whatever document, email, and calendar content Claude read. Each saved conversation also records the name, type, and size of every attached file and, in Excel, Word, and PowerPoint, the document's file path or URL.

Some files are kept whole:

- Images, PDFs, `.pptx` files, and `.potx` files that a user attaches.
- Every file attached to the chat in Outlook, in a third-party platform deployment, or while code execution is off.
- Any other file that Claude downloads to the device to work with, the files of skills a conversation used, and files that connectors return.

Data that Claude saves while it works is stored there too. These files and data can contain document content and, in Outlook, email and calendar data from Microsoft Graph.

A second database, `claude-chat-history-second`, has identical contents and scope. The add-in turns to it on a device where the browser couldn't create `claude-chat-history`, and conversations can then exist in both.

A third name, `claude-office-snipped-results`, relates to parts of a conversation that were moved out of Claude's working context. Current versions of the add-in hold those parts in memory and, for a saved conversation, with that conversation; the only thing they write to this database is the time of the last sign-out or account switch. Earlier versions also put the moved parts here, where they can include document content and are scoped to the device profile rather than to one user.